`/summarize`, a slash command in the research-agent demo of Anthropic's anthropics/claude-agent-sdk-demos repository, has Claude report the weak points of the research in two parts. Contradictions and Uncertainties covers areas where sources disagreed, information that couldn't be verified and topics needing more research. Knowledge Gaps covers questions that couldn't be answered, areas with limited information and recommended follow-up research.